**Our iOS integration with the Zoom Meeting SDK keeps failing in ways that don't seem related to each other. Where do these problems usually come from?**

The Zoom plugin for Claude, a partner-built plugin in the anthropics/knowledge-work-plugins repository, groups them into four failure domains in its Meeting SDK iOS lifecycle guide:

- Signature data that has expired or doesn't match.
- A role/host-token mismatch in the start flow.
- An app lifecycle interruption, meaning a phone call, an audio route change or the app going to the background.
- Delegate registration that is incomplete before meeting transitions.

Sorting each failure into one of these four domains gives you a place to begin. The role/host-token mismatch is tied specifically to the start flow of the join/start branch.